**I sent `@Claude !restart` in a Slack thread to wipe the history. Is the old conversation gone?**

It's archived, not deleted. Claude Tag archives sessions that Claude stops using. That covers a thread's session after `@Claude !restart`, a session that closed because the thread's first message was deleted, and channel-level sessions that Claude replaces after about an hour of quiet or about a day of age.

An archived session keeps its full transcript on Anthropic's side until one of three things happens: the channel's or workspace's data is deleted, a retention period for sessions deletes the session, or the session is deleted through the Compliance API.